**Does my GitHub MCP server connection go in `tools`? It gives the agent tools, so that seemed like the obvious spot.**

In Claude Managed Agents the connection goes in a different array, `mcp_servers`. That field of `agents.create()` holds MCP server connections, which are standardized third-party capabilities such as GitHub or Asana. The `tools` array is where the tools are declared, and it mixes three kinds: the pre-built Claude Agent tools (`agent_toolset_20260401`), MCP tools (`mcp_toolset`), and custom client-side tools. So the two fields divide the job. The GitHub server connection sits in `mcp_servers`, and MCP tools appear as `mcp_toolset` in `tools`, next to the pre-built toolset and any custom tools you define. An agent can have up to 256 tools and 20 uniquely named servers.